An Anthropic SDK client constructed with no credentials does the federation work itself in a GitHub Actions job where the Workload Identity Federation (WIF) environment variables are set. On its first request it takes the JWT from `ANTHROPIC_IDENTITY_TOKEN_FILE` and exchanges it for an Anthropic access token. That token is cached and is refreshed automatically ahead of expiry. In Python:

```python
import anthropic

client = anthropic.Anthropic()

message = client.messages.create(
    model="claude-opus-5-6",
    max_tokens=1024,
    messages=[{"role": "user", "content": "Hello, Claude"}],
)
print(next(block.text for block in message.content if block.type == "text"))
```